Hana's automated Claude Code run needs every subagent to follow a two-page list of house rules. Pasting all that text into the command has left her script with an unreadable, heavily escaped string.

Claude Code can read the rules from a file instead. The `--append-subagent-system-prompt-file` flag loads text from a file and appends it to subagent system prompts:

```bash
claude -p --append-subagent-system-prompt-file ./subagent-rules.txt "query"
```

It exists as the alternative to `--append-subagent-system-prompt` for text too long to pass on the command line. The two flags can't be combined, so if Hana also has a short inline rule, it belongs in `subagent-rules.txt` with the rest. Like its inline counterpart, the file flag applies only in non-interactive mode with `-p`.